**A single action that Claude never receives**

Felix builds a playlist MCP App for Claude with five actions. Four of them work. The fifth, which he registered as `add track!`, is never called.

The actions are app tools, registered in the app's view (one rendered instance of its UI), and their names follow strict rules. A name can contain only letters, digits, `.`, `_`, and `-`. It can be up to 128 characters long, and it must be unique in the view. Claude doesn't receive a tool whose name breaks these rules. The space and the exclamation mark disqualify Felix's name.

He renames it `add_track`, confirms that no other tool in the view uses that name, and sets `title` to "Add track" for the approval prompt. App tools aren't available in every organization or conversation.